A sales operations coordinator handles two recurring chores: turning long customer chat threads into tickets for finance, and repairing records where one field was entered wrong again and again. He is looking for examples of shortening both.

Anthropic's sales team uses Claude Cowork for each. To file a ticket, a team member copies a customer Slack thread into Claude Cowork and asks it to summarize the thread, create the ticket and post it to the finance-tickets channel after approval. Anthropic says this takes thirty seconds versus three to five minutes.

For the second chore, Anthropic's guide "How teams at Anthropic use Claude Cowork" recounts that a teammate used Claude Cowork to bulk-correct a field that was wrong across hundreds of Salesforce records. The guide describes that as a fix that would otherwise be a painful manual afternoon or a ticket to ops.